Unanswered Safety Cases put model access at risk under Enterprise Frontier Safeguards (EFS) on Amazon Bedrock. A Safety Case is the file that automated review places in the bucket when it finds possible misuse. If an end customer's Cases get no response and Anthropic also can't reach the platform serving that customer, the end customer might lose access to the models that EFS covers. The platform requests restored access by contacting its Anthropic account team.